A member can sign in to Microsoft without trouble and still find Microsoft 365 blocked in Claude, moments afterward or days on. The reason is that the browser sign-in is only the first step. Afterward, Claude's servers trade it for access tokens and later use those tokens to obtain Microsoft 365 access for the member. Anthropic's testing shows Entra applying Conditional Access to these exchanges as traffic from Anthropic's outbound IP addresses. They name the member and carry the device from connection time, while the member's present device and network aren't reflected. These are the server-side requests of Claude's Microsoft 365 connector.